**Bug report: a Go handler reads a field from the wrong union variant**

**Component:** response handling built on the Anthropic Go SDK. The report uses the illustrative `AnimalUnion` type, whose variants are `Dog` and `Cat`.

**Observed.** The line `breed := animal.DogBreed` compiles and runs for every value, and for cats it yields an empty string with no error.

**Cause.** A union is a value that can take one of several shapes. In responses, the SDK doesn't give each shape its own slot. It flattens all possible fields of the object variants into one struct, so `Owner` (shared), `DogBreed` (from `Dog`) and `CatBreed` (from `Cat`) all exist on every `AnimalUnion`, together with a `JSON` metadata field. When a union also admits primitive values, they show up as additional fields with an `Of` prefix and the tag `json:"...,inline"`. Response fields are ordinary values and not pointers, so there is no `nil` to reveal that a property was absent, and the field holds its zero value.

**Fix.** Convert to the variant before reading variant-specific data. Use `.AsAny()` in a type switch if the union provides it, or otherwise call a method of the form `.AsFooVariant()`.

```go
switch variant := animal.AsAny().(type) {
case Dog:
	fmt.Printf("dog: %+v\n", variant)
case Cat:
	fmt.Printf("cat: %+v\n", variant)
default:
	panic("unexpected type")
}
```

**Follow-up.** For a property that may be missing, check its metadata, as in `animal.JSON.Owner.Valid()`. The result is true only if the property was present, wasn't `null` and unmarshaled successfully.